**We dropped the Python helper for a raw schema and now get 400s. Same fields!**

*The Pydantic model has `json_schema_extra` tags that never caused trouble before.*

The helper was handling those tags for you. In Claude's structured outputs, most keywords outside JSON Schema return a 400 error naming the keyword. The Python and TypeScript SDK helpers for JSON outputs avoid that by moving such keywords into `description`. A raw schema keeps them as they are, and so does a strict tool (one with `strict: true`). On those two paths, delete the nonstandard keywords before sending the request to the Claude API. Some rules and limits are different on Claude 5.5 and earlier models.